Qt and GTK, the two GUI frameworks compared in the Zoom plugin's Video SDK Linux guide (in anthropics/knowledge-work-plugins), receive close ratings. For modern C++, the guide gives Qt "Better support" and GTK "Good support". On performance it calls Qt "Slightly better" and GTK "Good". The learning curve is rated "Moderate" for each. These are the guide's own assessments for apps built on the Zoom Video SDK for Linux, a C++ library.